**Briefing: Sprinto's Vendor and People Tools**

*What the plugin is.* Sprinto appears in the Claude marketplace at claude.com/marketplace/plugins/sprinto-mcp-plugins. Its listing describes help for authorized organization users with several kinds of work: answering security questionnaires, searching evidence and policies, and inspecting compliance status. The same description covers managing vendors, people, audits, controls, risks, policies, tasks, evidence and more. This briefing concerns the first two of those managed areas.

*Vendors and providers.* The Sprinto tool list includes three entries in this area. They are `action__ADD_VENDORS`, `action__ADD_VENDOR_DOCUMENTS` and `action__ADD_VULNERABILITY_SCANNING_PROVIDERS`. The first uses the plural VENDORS, while the second uses the singular VENDOR before DOCUMENTS.

*People and access.* Four listed tools relate to staff and their access: `action__ADD_STAFF_ROLE`, `action__ADD_SYSTEM_GROUP_MEMBERSHIP`, `action__ADD_MANUAL_BG_CHECK` and `action__ACCESS_USER_REVIEW_ACTION`. The last one stands apart because its action name begins with ACCESS, where the other three begin with ADD.

*The warning on the listing.* Users are told to use plugins only from developers they trust. The listing gives the grounds in these words: "Anthropic does not control which tools developers make available and cannot verify that they will work as intended or that they won’t change." That statement applies to the vendor and people tools named above as it does to the rest of the Sprinto list.